A two-person startup is writing an assistant for event planners. The founders have found that the outside services they care about are already offered by third parties as Model Context Protocol (MCP) servers. They have nothing of their own to distribute; they only want their application to use what others have published.

What fits is an MCP client. A developer builds an MCP client when the goal is to connect to existing third-party MCP servers. The client and a server communicate in both directions, and the server is the side that provides the tools.

The founders do not need to add a server of their own for this. In real-world projects you typically implement either an MCP client or an MCP server, not both, and a server is what you build to distribute a service to other developers.